Workload Identity Federation gives a Claude Console organization an alternative to Admin API keys for collecting data from the Usage and Cost Analytics API (beta). With a federation rule that has the `org:admin` scope, the collecting service gets short-lived tokens, and no long-lived key exists to leak. If the service uses an Admin API key, it should have one of its own, kept in a secrets manager and rotated regularly. Setting a key expiration when creating a Console Admin API key enforces that rotation.